Before wiring a payment-checking service into his booking agent, a freelance developer wants to know exactly which calls it offers and whether any of them can change anything.

The public MCP connector for OnChainDiligence exposes three tools, and its Claude marketplace listing says all three are read-only:

- `inspect_payment` inspects a payment proposal.
- `get_receipt` retrieves a public signed OCD receipt, where OCD stands for OnChainDiligence.
- `verify_receipt` verifies a receipt proof.

The tools fit the two moments that OnChainDiligence covers, before execution and afterward. The developer's agent would call `inspect_payment` while a payment is still a proposal, then use `get_receipt` and `verify_receipt` to fetch a receipt and check its proof. None of the three sends money, since OnChainDiligence does not execute payments, custody funds or hold signing keys.